`processed_at`, the ISO 8601 timestamp set when a Claude Managed Agents event finishes processing, is `null` on an event you send while that event is still queued behind earlier ones. Three event types are exceptions: `user.define_outcome`, `user.custom_tool_result` and `user.tool_result`. These are processed on receipt and echoed back with `processed_at` already populated.